# Test plan for a name-gated `confirm` callable

This plan exercises an approval callable for the beta browser toolset in Claude's Python SDK. The SDK calls it before browser actions (members) run. `ask_user()` is your prompt function, and the URL policy is your check on `navigate` URLs. The code under test, trimmed to web pages:

```python
name = context.member
if name not in {"javascript_exec", "file_upload"}:
    return True
detail = json.dumps(context.input.to_dict(), ensure_ascii=True, indent=2)
page = context.tab_url
where = json.dumps(page, ensure_ascii=True, indent=2) if page else "a tab with no URL"
question = f"Allow {name} on {where}?\n{detail}"
...  # tabs without an http or https URL return ask_user(question) here
key = (name, page, detail)
if key not in granted and ask_user(question):
    granted.add(key)
return key in granted
```

| Case | Expected result |
|---|---|
| Any gated call | The prompt shows the member, the URL and the input |
| Tab has no URL | The prompt reads "a tab with no URL" |
| Input or URL contains non-ASCII characters | They appear as escapes, since both values can carry page text |
| Approved call repeated unchanged | Allowed, with no second prompt |
| Same member, edited input | New prompt |
| Same input, another page | New prompt |
| Person declines | Refused, and nothing is added to `granted` |
| `navigate` to a `javascript:` URL, callable tested alone | Approved, because the member name is `navigate` |

The last row is a known gap: such a URL runs script in the current page. Add a full-toolset test confirming that it is refused. In Anthropic's example, the URL policy rejects it before `confirm` is called.

A TypeScript port escapes by applying `JSON.stringify` and replacing matches of `/[^\n\x20-\x7e]/g` with `\uXXXX` sequences, and it should pass the same escaping case.